Beekeepers talk to a hive-management assistant all season, and its Python backend simply deletes the oldest turns once a chat gets long. The developer would prefer to condense the history. The app uses Claude Opus 4.6 on Amazon Bedrock's `bedrock-runtime` endpoint.

Compaction on demand fits: it is a beta, named `compact-2026-09-04`, that summarizes the conversation in `messages`. The request carries both the beta name and `compaction={"type": "summarize"}`.

```python
from anthropic import AnthropicBedrock

client = AnthropicBedrock(aws_region="us-west-2")

response = client.beta.messages.create(
    model="global.anthropic.claude-opus-4-6-v1",
    max_tokens=16000,
    betas=["compact-2026-09-04"],
    messages=[
        {"role": "user", "content": "Hive 3 looks crowded."},
        {"role": "assistant", "content": "Did you see queen cells?"},
        {"role": "user", "content": "Two, on the lower frames."},
    ],
    compaction={"type": "summarize"},
)
print(f"Stop reason: {response.stop_reason}")
```

The SDK version matters. `pip install -U "anthropic[bedrock]<2"` installs the last major version of the Anthropic Python SDK before API version `2026-10-21`. Models numbered 4.6 or lower can answer that newer version with a 400 error on Bedrock.